Streamline Icons is a plugin that appears in the Claude marketplace, the directory of plugins on claude.com. Its maker is Streamline, and its listing carries the label "Anthropic verified". The plugin's job is to insert graphics from Streamline, namely icons, illustrations, elements and emojis, in PNG and SVG formats.